The build breaks on a Java tool that lets real-estate agents ask Claude about lease PDFs. Its author had imported all three classes involved in uploading and attaching a lease from one package, assuming that they lived together, and the compiler cannot find one of them.

They sit in two packages of the Anthropic Java SDK. `FileMetadata` (the object an upload returns) and `FileUploadParams` (the upload's parameters) belong to the Claude Files API and come from `com.anthropic.models.files`. `DocumentBlockParam`, the block that references the uploaded file inside a message, comes from `com.anthropic.models.messages`. The correct imports are:

```java
import com.anthropic.models.files.FileMetadata;
import com.anthropic.models.files.FileUploadParams;
import com.anthropic.models.messages.DocumentBlockParam;
```

These go with `client.files()`, the out-of-beta entry point to the Files API, which takes no beta header and needs SDK 2.56.0 or later.